**Choosing between the beta and standard Messages call in Python**

An agent loop that sometimes enables beta features and sometimes does not has two SDK methods to pick from on every turn. The research agent in the Claude Cookbook's context engineering notebook builds one `kwargs` dictionary with the model, system prompt, tools and messages. Settings for managing the context window go in under the key `context_management`, and the list of beta features goes in under `betas`. A request with betas is sent by `client.beta.messages.create(**kwargs)`; any other request uses `client.messages.create(**kwargs)`.

```python
kwargs = dict(model=MODEL, max_tokens=4096, system=SYSTEM_PROMPT,
              tools=tools, messages=messages)
if context_management:
    kwargs["context_management"] = context_management
if betas:
    kwargs["betas"] = betas
    response = client.beta.messages.create(**kwargs)
else:
    response = client.messages.create(**kwargs)
```